Terraform halts before making a single resource when a developer at an event-ticketing company tries to create a bucket for Claude. Nothing looks broken in the AWS account, so the cause is unclear.

The Terraform setup file for an Enterprise Frontier Safeguards (EFS) customer-held bucket on Claude Platform stops on purpose in three cases. One is a bucket name that's already taken, whether in the company's own AWS account or anyone else's. Another is a region in AWS GovCloud (US), China or another separate part of AWS, since the Anthropic AWS account that the IAM roles trust exists only in the standard regions. The third is a mismatch, where `AWS_REGION` or the AWS profile sets a region that differs from the `region` variable.

The developer checks the name, confirms the credentials belong to a standard AWS account, and sets `AWS_REGION` and `region` to the region in the Claude Console's command.